**I assumed Anthropic always notifies a customer when their Linked billing connection to our app goes away. One of ours lost the link and heard nothing. Is that a bug?**

It can be expected behavior. Linked billing, the Claude API beta that bills your app's usage to a customer's Claude organization, has several endings that send the customer no email:

* An Admin of your organization unlinks the customer in the Console.
* Your back end reuses a refresh token more than 30 seconds after its first use.
* You remove the test user who approved the connection from your app's **Test users** list.
* You delete your app, which ends every connection at once.

If nobody on your team unlinked the customer, removed a test user or deleted the app, check whether your back end sent a refresh token again after the 30-second window.